The containers at a chess-coaching service run with a read-only root filesystem, and a few developers test on Windows laptops. The team now wants its Claude agent to keep notes on each student's weak openings from one session to the next.

Memory stores in Claude Managed Agents fit the goal. Anthropic stores their contents, copies them into a self-hosted sandbox for the session, and memory changes sync back. Two host conditions apply. First, the host must be POSIX, meaning Linux or macOS. Windows is not supported for memory stores, because the worker opens memory files with `O_NOFOLLOW`. Second, `/mnt/memory` must be writable, so the read-only containers need a writable location at that path. The worker matters too: the SDK's `EnvironmentWorker` handles memory stores, while the `ant` CLI worker does not mount them. The Windows developers move their memory tests to a Linux or macOS host.